The opening API call of a Python tool-batching loop for Claude Fable 5.1 goes out with no reminder attached. The history at that point is only the user's request, such as `{"role": "user", "content": "Summarize pyproject.toml and README.md."}`. After the model asks for tools and the loop appends the first results as a user turn, the reminder to request independent calls in one response appears for the first time. It is the batching nudge, sent as a beta turn-scoped system message (`clear_at: "next_user_message"`, header `mid-conversation-system-clear-at-2026-08-21`).